A marketing agency keeps 65 client logins in one vault on the Claude API. Mei, who builds the agency's admin dashboard, notices that her screen shows only 20 of them after a request, and she wonders why the rest did not arrive.

Twenty is the default page size of the beta List Credentials endpoint, `GET /v1/vaults/{vault_id}/credentials`. Its optional `limit` query parameter is a number that sets the most credentials returned on one page, and it can go up to 100. With `limit=100`, all 65 of Mei's entries can fit on a single page:

```bash
curl "https://api.anthropic.com/v1/vaults/$VAULT_ID/credentials?limit=100" \
    -H 'anthropic-version: 2026-10-21' \
    -H 'anthropic-beta: managed-agents-2026-04-01' \
    -H "Authorization: Bearer $ANTHROPIC_API_KEY"
```

Once the vault holds more than 100 credentials, no permitted `limit` covers them all, and the dashboard has to request further pages.